**Q: MCP connector and ZDR: covered or not?**

Not covered. The MCP connector on Claude Platform is not eligible for zero data retention (ZDR). Data for this feature is retained according to the standard policy. The MCP connector is the beta feature that lets a Messages API request reach remote Model Context Protocol (MCP) servers with no separate MCP client, by passing `mcp_servers` and an `mcp_toolset` entry in `tools`. If you are listing which Claude API features fall under ZDR, put the MCP connector in the "not eligible" column and treat its data as subject to standard retention.